The `ClaudeForFoundationModels` repository on GitHub, at https://github.com/anthropics/ClaudeForFoundationModels, is the home of Claude for Foundation Models, the beta Swift package that makes Claude a server-side model in Apple's Foundation Models framework. It holds three resources: the package's source, the runnable example, and the issue tracker. Bug reports for the package go to that tracker as GitHub issues.